The Immersive Experiences guide in the Zoom plugin for Claude gives three pieces of rendering advice for apps that draw custom meeting layouts with the Zoom Layers API. Backgrounds should be pre-rendered to a single canvas image. Calls to `drawImage`, the method used for backgrounds in the guide's architecture, should be minimized during animations. For smooth transitions, the guide says to use `requestAnimationFrame`. All three appear under its heading Performance Considerations.